A scriptwriting tool's agent remembers plot details for each screenplay, and a data analyst wants to chart how those details changed across drafts. Her ticket asks for a custom AWS IAM policy, but her role may already be enough.

On Claude Platform on AWS, these saved details are memories in a memory store, and reading them is authorized by the `GetMemoryStore` action. It covers the store's metadata, all of its memories and its memory version history. Three managed policies include it through their `Get*` wildcards:

- `AnthropicReadOnlyAccess`
- `AnthropicInferenceAccess`
- `AnthropicLimitedAccess`

If the analyst's role has any of the three attached, she can already call `GET /v1/memory_stores/{id}/memory_versions` for her chart. The reverse also holds: attaching one of these policies to any principal lets it read memory contents and past versions, not just store metadata.